Whether a flaw sits in the Model Context Protocol (MCP) specification, in one of the official SDKs, or in another MCP project repository, it can be reported non-publicly on that same repository at `github.com/modelcontextprotocol/<repo>/security/advisories/new`. This works because the MCP project has turned on private vulnerability reporting for the specification repository and for every official SDK and project repository.